Claude Academy's "AI Fluency: Framework & Foundations" course sets out to build a lasting framework for working with AI systems. It aims to go beyond simple, temporary tips and tricks. The goal is a set of skills that stay relevant as AI technology evolves, so that what a learner takes away remains useful after the technology has changed.